A garden center has a product catalog, a cart service and an order system, but no assistant code at all. Its developer wants a starting project shaped around those systems and would like to see the plan before anything is generated.

The Claude Code plugin included with Claude for commerce, an open-source blueprint for commerce agents, has a command for this:

```
/scaffold-commerce-agent
```

It begins with an interview about the stack, then plays the plan back, and then scaffolds on the blueprint's reference packages. The result can be a shopping agent, which customers use inside the app, a merchant agent, which serves the people running the store, or both. The garden center could ask for only the shopping agent. The plugin reads the cloned Claude for commerce repository as its reference, and the repository README explains how to install it.